**Our agent has been paused for a long time. The idle clock on its sessions stops during a pause, right?**

Don't count on that. On a self-hosted Claude Managed Agents server, a session's idle time can keep counting while its agent is paused. A session that has gone past its idle limit can lose its `/workspace` volume, and the files in it, soon after you unpause the agent.

The limit comes from `CMA_SANDBOX_WORKSPACE_KEEP` on Docker Compose and from `dispatcher.retentionDays` on Kubernetes. To keep the files, reset the idle time first: as an administrator, wait until the agent's status is `paused`, then send an update session request with no changes to each idle or `paused` session just before you unpause.